**Q: I'm new to making slide decks with Claude tasks. I use Manual mode, so will it ask me every single time it saves?**

No. Claude Desktop v19.56994.1 (December 22, 2026) changed the approvals for slide decks and designs in third-party (3P) deployments. In Manual mode, a task asks at two points: before it makes a deck or design, and before it first saves it. It no longer asks at each later save.

Scheduled tasks were changed in the same release. They can make slide decks and designs, and save them, without asking.